**Google Cloud Storage bucket details from an EFS customer**

Google Cloud Storage buckets held by a customer for Enterprise Frontier Safeguards (EFS) on Claude Platform need four values from that customer: a new bucket name, its region, the Google Cloud project number, and the project ID. The number and the ID are both required, so ask for each. Ahead of the region choice, give the customer the supported Cloud Storage regions and the organization policies that they should check.